**I'm an Admin in our Claude Enterprise organization, so I should be able to manage the blocked sensitivity labels, shouldn't I?**

The Admin role can't manage them. Sensitivity label blocking, the beta that keeps Claude from working with Microsoft 365 content carrying chosen Microsoft Purview labels, is managed by an Owner or Primary Owner on an Enterprise plan. A custom role works too, provided it has Owner access. A custom role with only the Privacy permission doesn't qualify, even though the setting sits under Organization settings > Data and privacy. Ask an Owner, the Primary Owner, or someone whose custom role has Owner access to make the changes.